**Q: My understanding is that dd-meeting-prep doesn't hand out one generic question list, and that the layout changes with the kind of meeting. Correct?**

Correct. The dd-meeting-prep skill, part of the private-equity plugin in Anthropic's anthropics/financial-services repository, organizes due diligence questions by priority and topic, and the structure depends on the meeting type. For a management presentation, it sorts questions into six topic groups: Business Overview, Revenue & Growth, Competitive Positioning, Operations & Team, Financial Deep-Dive and Forward Look. Business Overview is labeled as the warm-up and includes prompts such as "Walk us through the founding story and key milestones". Expert network calls and customer reference calls each have a separate set of five suggested question lines instead of those six groups.